Users of a voice-memo organizer sometimes tap "summarize" before recording anything. The app sends the empty conversation to the Claude API anyway, and a 400 `invalid_request_error` comes back.

Since a 400 is not retryable, the remedy is to validate the request structure before sending it. Three things need checking: `model` is a valid model ID, `max_tokens` is a positive integer, and the `messages` array is non-empty. A plain Python guard can do this, with `known_model_ids` being a set that the app maintains:

```python
def check_request(body, known_model_ids):
    if body.get("model") not in known_model_ids:
        raise ValueError("model must be a valid model ID")
    max_tokens = body.get("max_tokens")
    if type(max_tokens) is not int or max_tokens <= 0:
        raise ValueError("max_tokens must be a positive integer")
    if not body.get("messages"):
        raise ValueError("messages must be non-empty")
```

The third check catches the empty memo, and the app can ask the user to record something first.